One saved note in a veterinary clinic's agent setup lists the wrong opening hours. Priya, the freelancer who maintains it, wants to read that note, fix it, and remove an obsolete one next to it. Her habit from other APIs is to reach for `PATCH` or `PUT` for the fix.

In the beta Memories API for Claude Managed Agents, a single memory inside a memory store has its own address, built from the store ID and the memory ID. Three methods work on it:

```
GET    /v1/memory_stores/{memory_store_id}/memories/{memory_id}
POST   /v1/memory_stores/{memory_store_id}/memories/{memory_id}
DELETE /v1/memory_stores/{memory_store_id}/memories/{memory_id}
```

`GET` retrieves the memory, `POST` updates it and `DELETE` deletes it. Priya retrieves the note with `GET`, corrects the hours with `POST` to the same address, and sends `DELETE` with the obsolete note's ID.